Your record of an old CA's fingerprint goes onto the expected list in a Claude Enterprise MCP tunnel check in either of two cases. In the first, a certificate authority (CA) replacement failed or isn't finished, or a CA was lost, and some proxy, including one on an added host, might still serve the old server certificate. In the second, an install that has ever connected to this tunnel prints nothing, or prints a fingerprint that an Owner can't locate under **Certificates**.